**First week administering Claude Tag. What do I need besides a block entry to really keep Claude away from a site?**

You also need an environment that doesn't allow the host. Domain entries, the allow and block rules in a Bundle, apply only to requests that go through Agent Proxy. In an environment that Anthropic hosts, several kinds of traffic fall outside them: pages that Claude opens with its fetch tool, plain HTTP requests and some package installs. The environment's network access setting controls those, and a domain entry neither allows nor blocks them. To keep the fetch tool and plain HTTP requests away from the site, pair the block entry with an environment that excludes it. The Claude Tag API for managing entries is in beta and restricted to Claude Enterprise organizations.